Operations staff at a podcast production company follow a runbook: whenever a hosting-platform token changes or is withdrawn, stop every transcript-publishing job and launch it again. The restarts throw away work in progress.

With vaults in Claude Managed Agents (beta, header `managed-agents-2026-04-01`), that step can go. A vault is a stored collection of an end user's credentials, referenced by a session through `vault_ids`. The platform re-resolves credentials periodically, both during a session and during the vault lifecycle. Rotating, archiving or deleting a credential therefore takes effect in sessions that are already running, with no restart.

The runbook shrinks to one action on the credential itself. To rotate it, call `client.beta.vaults.credentials.update(...)` in the Python SDK. To withdraw it, archive or delete it. Because re-resolution is periodic, the change reaches a running session when its credentials are next re-resolved.